Data loss prevention, archiving transcripts in real time, and enforcing rules specific to an organization are all common reasons to route Claude traffic through a server the organization runs. On Enterprise plans, the feature for these jobs is inference hooks, which delivers each prompt to that server before Claude begins generating and waits for an allow or deny answer.